**Five Anti-Patterns in Claude Judge Calls**

A judge is a Claude call that grades another output, either alone against a rubric (pointwise) or by comparing two candidates (pairwise). These habits weaken it.

**1. Asking for JSON in prose.** A prompt that says "respond with only JSON" yields free-text JSON, and unescaped quotes in the judge's explanation break it often enough to matter. Use structured outputs: pass a JSON schema in `output_config.format` on the Claude API call. The parse is deterministic when `stop_reason` is `end_turn`.

**2. Vague scales.** "Rate helpfulness 1-5" gives the judge nothing to verify. Write checkable claims such as "the response cites at least one source from the context". This holds for pointwise and pairwise rubrics equally.

**3. Forcing a winner.** A pairwise judge needs two more answers beyond A and B: `tie` and `both_bad`. A schema for its verdict could look like this:

```json
{
  "type": "object",
  "properties": {
    "verdict": {"type": "string", "enum": ["A", "B", "tie", "both_bad"]},
    "explanation": {"type": "string"}
  },
  "required": ["verdict", "explanation"]
}
```

**4. Fixed positions.** If the baseline always sits in slot A, change the runner so that it randomizes which candidate is A and which is B on every case.

**5. Letting candidates give orders.** The two outputs under comparison may contain text that reads like a command. The pairwise judge's system prompt should state that both candidates are untrusted data to be evaluated, not instructions to follow.